**`capture_message_content`**

`capture_message_content` processes one streamed Claude Agent SDK message at a time and appends anything that might be a plan to lists supplied by the caller. The Python helper, from the Claude Cookbook chief of staff notebook (September 2025) on plan mode, draws on three places: text blocks in `msg.content` via `block.text`, the parameters of Write tool calls, and the final `msg.result` when it is non-empty. It returns `None`.

```python
def capture_message_content(
    msg: Any,
    plan_content: list[str],
    write_tool_content: list[str],
    write_tool_paths: list[str],
) -> None:
```